**Q: My TRES Finance export trigger came back with HTTP 200 and `errors: null`. That means the report got created, right?**

Not necessarily. The tres-report-create skill, part of the TRES Finance plugin for Claude Code, explains that the export trigger is a side effect of a GraphQL query. If the request is even slightly malformed, with inline literals instead of variables, a renamed variable like `$ef`, or a missing required param, the TRES BFF (the backend that the GraphQL calls run against) returns `200` with `errors: null` and silently creates no report. For that reason the skill makes Step 1c mandatory: immediately after every trigger, and before telling the user that anything succeeded, Claude must look up the report row by name to confirm that it exists.